**Can Claude run real Sumo Logic queries, with a time window?**

It can, through the Log Search capability of the Sumo Logic plugin in the Claude marketplace. The tool that executes a search is `log-search___runLogSearch`. Log Search runs Sumo Logic queries and offers three features with them: time-range filtering, aggregation and auto-parsing. Because the plugin is driven through natural language, you can describe the search that you want, for example a count of log entries over a stated period, and Claude runs it as a Sumo Logic query against your connected environment.